A robotics graduate student wonders whether companies that build self-driving systems use AI agents to write code, or whether such tools stay with web and app teams.

Nuro is one documented case. It is a physical AI company developing universal Level 4 autonomous driving technology. According to Anthropic's article "Running auto mode in production", dated August 7, 2026, Nuro adopted Claude Code in late 2025, and by March it was the most popular agentic coding tool at the company. That puts only a few months between adoption and first place among such tools at Nuro.

The article profiles Nuro as one of three companies using auto mode, the Claude Code setting in which a classifier evaluates each action and blocks those that look potentially harmful. The other two companies are Gusto and Garner Health.